Three constants sit in the config file of a wedding-planning app, one per cloud, each meant to hold the number of days that Anthropic's encrypted files remain in the team's bucket. The developer runs Claude in three places and has left all three blank.

One value fills them. The files are Sealed Safety Data from Enterprise Frontier Safeguards (EFS), a beta feature: prompts, responses, and model reasoning, encrypted in Anthropic's format for automated safety monitoring. Their retention period is up to 28 days after the request is sent. That limit is identical on Claude Platform, on Claude Platform on AWS, and on Claude Models on Google Cloud (Anthropic managed). The developer can collapse the three constants into one maximum of 28 days, noting that on Claude Platform with Amazon S3, old versions and some objects stay longer.